The macOS Video SDK versioning reference in the partner-built Zoom plugin for Claude carries a warning about framework size. Large framework bundles, it says, may include unrelated symbols. Its advice for an app that uses the Zoom Video SDK for macOS is therefore to keep the surface area minimal. The warning is listed among the contradictions or drift to watch.